A recipe-import service written in Go wraps its Claude API calls in code that decodes each failed response and searches the text for certain phrases, trying to single out one particular cause of failure. The matching is awkward to maintain.

SDK error codes, added to the Claude client SDKs on November 4, 2026, replace that parsing. Each API error now carries three things from the API: the error code, the message and the details. Every error code also has its own exception class, so code can catch one cause specifically. Go is the variation: there, each error code is a constant.

The Go service can therefore compare an error's code with the matching constant and delete its string search. A companion service using an SDK in another language would catch the exception class for that code. Either way, the first step is updating to the latest SDK version.